**Q: My scripted `claude -p` job started printing "Warning: this sign-in" to stderr. What's that about?**

Your stored claude.ai login is close to ending. Claude Code tracks an earlier and a later end date for that login, and once the later date is under 10 days away, a `claude -p` run with text output prints `Warning: this sign-in` on stderr.

Take it as the cue to sign in again before the earlier date, using `/login` or `claude auth login`. To see both dates, run the command below and, on Claude Code v2.1.318 or later, read the line that begins with `Sign-in`:

```bash
claude auth status --text
```